**The coordinate origin in Claude's image results**

The origin `(0, 0)` of the coordinates Claude returns for an image on the Claude API is the image's top-left corner. From there, x grows toward the right and y grows toward the bottom. This is the standard image convention. In a bounding box requested as `[x1, y1, x2, y2]` with top-left and bottom-right corners, the first pair therefore has the smaller values and the second pair the larger ones.